**I want to log which code a marketplace validation ran against, but `ref` is sometimes `null`. Which field should I record?**

Record `commit_sha`, the commit that was validated. In a marketplace validation report from the Claude Enterprise Plugins API, `ref` is only the name of the branch that was read. It is `null` in three cases: no branch was named and the default branch was read, you passed a commit SHA, or you validated an archive.

Treat `commit_sha` with more care for `validate_archive`. With an archive downloaded from a Git host, the value is whatever commit the host recorded in the ZIP file's comment field, if it recorded one, and that value is not verified.